**Counting and reconciling figures in the `data-consolidate` skill**

Anthropic's Claude for Manufacturing plugin includes a skill called `data-consolidate`, which joins a plant's scheduled exports and connector data into one dataset and describes the result in a data quality report. Step 7 of its workflow governs the numbers in that report. The skill tells Claude to count every stated figure in code and place it in the figures block defined by `../../shared/computed-figures.md`. The counted figures are rows in, rows joined, rows matched exactly, rows matched after normalization, rows awaiting a proposed fix, records per mismatch class, rows per integrity flag, and actuals rows flagged `probable_standard`, the flag for recorded hours that look like the ERP posting the routing standard.

Two checks must pass before any sentence is written from the block. Exact matches plus normalized matches must equal the matched total, and the normalized total must equal the sum of the classes that make it up. The skill's reasoning is that a headline which disagrees with the report's own class counts is the first thing a reader finds, and it discredits every finding beside it.

The reconciled block then appears in the report, each count paired with the filter that produced it. Alongside it are each source's freshness and coverage window, rows in versus rows joined per entity, every normalization rule applied, every integrity flag by name and count with example rows, and one line on what each finding means for the plant. Where routings or actuals were read, the report adds time-unit flags naming both units, work centers with no cell, and each `probable_standard` row with its arithmetic, or it names the routing tab as missing.

The intended reader is a quality manager or supervisor, who should learn what to go fix in their own vocabulary. In the skill's words, "If it reads like a diff, it has failed."